**Starting or editing a presentation at my.idecide.com with Claude**

Building new or editing? That question is part of a full intake that also includes creating the new presentation, all for interactive myiDecide presentations made directly in the myiDecide Builder at my.idecide.com. The intake is run by a skill that ships with iDecide Interactive's myiDecide Builder plugin in the Claude marketplace. The skill, which handles both building and editing, is named `idecide-presentation-builder`.